Rosa has inherited a small integration server at a logistics firm, written in TypeScript some time ago, and she wants a reference that matches the library it already uses. Her colleague Ahmed is starting a brand-new server the same week and asks whether the same reference suits him.

It suits Rosa only. The file `skills/mcp-builder/reference/node_mcp_server.md` in Anthropic's `anthropics/skills` GitHub repository is titled "Node/TypeScript MCP Server Implementation Guide," and it covers v1 of the TypeScript SDK, the package `@modelcontextprotocol/sdk`. Its opening notice reads: "Use it only for projects that already depend on v1. For new servers, use the v2 guide." If Rosa's project depends on v1 of `@modelcontextprotocol/sdk`, the guide applies to her work. Ahmed's project has no existing dependency on v1, so he should follow the v2 guide instead.